**Rotate token**, on an MCP tunnel's detail page in the Claude Console, invalidates the current tunnel token the moment it is clicked. In a Docker Compose deployment of Claude Platform MCP tunnels (research preview), this opens a window of risk. A host that has not yet had `TUNNEL_TOKEN` updated and cloudflared restarted cannot reconnect if its cloudflared restarts because of a crash or a reboot. Update all hosts promptly after the click.